**Adding to a Claude Tag Bundle list that exceeds 1,000 repositories**

Say people filled a Bundle's read-only list in claude.ai until it held 1,200 entries. Reading it, resending it and trimming it are all allowed. A request that adds a repository, however, must cut the list to 1,000 distinct entries at the same time, or it returns `400` with `repository_limit_exceeded`. The request in question is Update Bundle Repositories, part of the beta Claude Tag API for Claude Enterprise organizations only.